An engineer at a real-estate listings site blocked uploads and bulk jobs on a Claude Platform on AWS workspace last week. Today she notices that her service role, which holds the `AnthropicInferenceAccess` managed policy, can still list old files and download results of earlier bulk jobs.

Her IAM Deny statement names `aws-external-anthropic:CreateBatchInference` and `aws-external-anthropic:CreateFile`, and those two actions cover creation only. The remaining file and batch actions for getting, listing, canceling and deleting are not denied unless the statement lists them too.

`AnthropicInferenceAccess` includes the `Get*` and `List*` wildcards, plus `CancelBatchInference` and `DeleteBatchInference`. That explains what she sees: `ListFiles` lists files, `GetFile` downloads file content, and `GetBatchInference` downloads batch results. To close any of these, she adds its full name, such as `aws-external-anthropic:GetFile` or `aws-external-anthropic:GetBatchInference`, to the `Action` list of the Deny statement.